**I'm drafting the heads-up email for our Claude Enterprise domain claim. What should be in it?**

Consider covering five points:

- What's happening: the date that accounts on your email domain come into the company's Claude organization, and the 30-day window that runs from that date.
- The choice: bring existing conversations and projects into the new organization account, or start fresh. Custom skills and connected apps won't carry over either way, so people should save what they rely on first.
- The transition: when the window closes, a fresh account is the default and the personal account is deactivated.
- What to expect: a deadline reminder by email and in the product.
- Questions: the admin or help channel to contact.

Send it before you initiate the claim.